**Rejected requests and reluctant replies: telling two Claude tool-use failures apart**

After an application runs a tool for Claude, it sends a follow-up request containing the conversation so far and a `tool_result` block with the tool's output. That step can go wrong in two ways that look nothing alike, and the form of the failure indicates which part of the request to inspect.

The first is a rejection by the Claude API. The status is HTTP 400, the error type is `invalid_request_error`, and the message contains this text:

```
`thinking` or `redacted_thinking` blocks in the latest assistant message cannot be modified
```

Here the fault lies in the assistant's side of the history. `thinking` and `redacted_thinking` are the two kinds of thinking block that Claude's message can carry, and the application changed them between receiving the message and sending it back. The place to look is whatever code handles the assistant message before the follow-up goes out.

The second failure shows up in what Claude says. Claude declines to act on the tool's result, or it turns to the user and asks for confirmation of instructions that appeared in the result. Both responses indicate that Claude has flagged the result as prompt injection. The probable fault lies on the application's side of the exchange: the developer's own directions were written into the `tool_result` content. The place to look is the code that builds that content.

| Signal | Part of the request to inspect |
| --- | --- |
| 400 `invalid_request_error` about thinking blocks | The assistant message being sent back |
| Refusal, or a request to confirm instructions | The `tool_result` content |